**`SendMessage` refusals in Claude Code 2.1.235 and 2.1.236**

`SendMessage`, which Claude Code sessions use to message each other, gained two up-front refusals. In 2.1.235 it began refusing messages too large for cross-session delivery, which had been silently dropped. In 2.1.236 it began refusing further messages to a session once a rapid burst would exceed what that session's inbox accepts; earlier, those were reported as sent while being dropped.